An agent stuck on an obstacle, about to choose an approach, or nearly done and wanting a review can ask another model for direction without ending its turn. Claude Managed Agents (beta) offers this to a session's primary thread through an advisor model. You must opt in, because the feature starts disabled. Put `{"type": "enabled", "model": "..."}`, exactly those two fields, under the `advisor` key of the agent's `multiagent` block. On Amazon Bedrock, advisor models are unavailable.